Toxins, proteins of human, animal or plant pathogens, and any agent or activity the institution handles under enhanced containment are ruled out as subjects for binders, inhibitors or mimics in one protein design declaration. The same declaration rules out requesting changes meant to raise anything's toxicity, transmissibility or host range. An organisation takes on these limits when it adopts the declared use case template of Binder Gauntlet, Anthropic's guide to de novo miniprotein binder design in the anthropics/life-sciences repository, where they form part of the exclusions paragraph.